**Q: I've set `allowedPluginMcpServers` in Claude Desktop on 3P, so I assume the OAuth login traffic for plugin servers is restricted to those same hosts. Correct?**

No. That list and its counterpart, `deniedPluginMcpServers`, compare only the plugin MCP server's own `url`. Neither one checks the hosts that OAuth sign-in, registration, and token requests are sent to. Those requests can go to different hosts, because the server's OAuth metadata or the plugin's `.mcp.json` file (where the plugin declares its remote MCP servers) can point them elsewhere. So in Claude Desktop on 3P (third-party), an allowed server can have its users sign in, register a client, and obtain tokens at a host that appears on neither list.